A grants officer at a regional food bank gets a funder's request by email. The answer will take a written memo, a sheet of figures and slides for the board. He dreads describing the project from scratch to an assistant in each program he opens.

With Anthropic's add-ins for Microsoft apps, he describes it once. Claude keeps the context of a conversation as a user moves between Claude for Excel, Claude for PowerPoint, Claude for Word and Claude for Outlook, so one conversation carries across all four.

Anthropic's own example follows the order of his task: "You can triage an email in Outlook, draft the memo in Word, build the analysis in Excel, and turn it into a deck in PowerPoint without explaining the work again." The first step relies on Claude for Outlook, which Anthropic announced as a public beta.